Passing a model, an effort level, a permission mode, settings, directories, plugins or MCP configuration on the command line when opening agent view became possible in Claude Code v2.1.142. Agent view is the research-preview screen that lists background sessions. In that release `claude agents` began accepting `--model` and `--effort`, the permission flags `--permission-mode` and `--dangerously-skip-permissions`, the flags `--settings`, `--add-dir` and `--plugin-dir`, and the two MCP flags `--mcp-config` and `--strict-mcp-config`.